**Planning a browsing agent for difficult questions. Single Claude Fable 5, or an orchestrator setup?**

For hard browsing work, the single model was the cheaper route in Anthropic's testing. An orchestrator is an architecture where a lead model delegates pieces of the task to a worker model. On the full BrowseComp set, a benchmark for browsing agents, Claude Fable 5 alone reached the accuracy of the orchestrator configuration measured on that set at 22% to 30% lower cost. Delegation saved money in a different situation: 10 BrowseComp problems that both configurations had already solved, representing routine work with occasional very expensive runs. That result didn't carry over to the full, harder set, so don't use it to budget for difficult questions.